Changing an organization's Claude Code managed settings mode and its RBAC Group order does not take two separate calls. One atomic write can change both, or either one alone. That write is Update Claude Code Managed Settings Configuration in the beta Claude Code Managed Settings API:

```
POST /v1/organizations/claude_code/managed_settings/configuration
```

To see the current mode and order, a client sends `GET` to that path instead, an operation called Get Claude Code Managed Settings Configuration.